Older agent code may configure compaction on the client, through an option of the Claude SDK's beta tool runner. Such code needs replacing on Python SDK 1.0.0 and later, and on TypeScript or Ruby releases sending API version `2026-10-21`. A runner-based agent can switch to server-side compaction (beta `compact-2026-01-12`, edit `compact_20260112` in `context_management`) or compact before the next turn when it chooses (beta `compact-2026-09-04`; `compactBeforeNextTurn()` from `@anthropic-ai/sdk` 0.127.0, `compact_before_next_turn()` from `anthropic` 1.7.0). Only the old client-side compaction option was removed.